Setting red lines, testing responses, shaping tone, and judging usefulness in real on-the-job moments are four tasks that domestic workers help carry out for an AI tool made to support them. Alistair Stephenson, Chief Strategy and Impact Officer at the National Domestic Workers Alliance, listed them to Anthropic when explaining why worker governance is central to the alliance's tool, Ask Aya.